To work out which Claude API version a TypeScript application's requests run under, look at the SDK release that the project has installed. The deciding factor is what the current API version was when that release's major version shipped. For `2026-10-21`, the earliest match is 1.0.0 of the Anthropic TypeScript SDK. The number to check is therefore the major version of the `@anthropic-ai/sdk` package, not its minor or patch number.